For a recent turn to stay word for word through compaction on the Claude API, it must never enter the summarizing request, because whatever messages that request contains all end up in the summary. Sending the full history would fold the newest exchanges in with the old ones. Keep-tail compaction (beta) avoids this by passing only the older turns as `messages` on the call that sets `"compaction": {"type": "summarize"}`.